**Vision**

Vision is the Claude Platform feature for image input. With it, Claude can read and analyze images that a developer sends. All current models, namely Claude Fable 5.2, Claude Opus 5.6, Claude Sonnet 5.6 and Claude Haiku 5.5, accept both text and image input, and their output is text.